Will a simple question sent to the Claude API skip thinking? It can, but how often depends on which model answers. At `high` effort and above, for instance, Claude Fable 5.2 and Claude Mythos 5.2 precede almost all of their replies with thinking. In general, harder queries and higher effort levels draw more reasoning. This scaling is the work of adaptive thinking, the feature on Claude 4.6 and later models and Claude Mythos Preview that lets Claude determine how much reasoning each request needs.